A museum's developer is adding an audio-guide script generator and needs output in Icelandic and Welsh. He checks Anthropic's multilingual benchmark table for Claude, finds neither language, and concludes that both are off limits.

Absence from that table does not mark a language as unsupported. Claude is capable in many languages beyond the ones that Anthropic benchmarks, and it handles most world languages written in standard Unicode characters. Quality is not uniform, though. Claude is particularly strong in widely spoken languages, and it keeps meaningful capabilities in languages that have fewer digital resources.

The right step is to test with the languages that matter to the product. Here that means generating sample guide scripts in Icelandic and Welsh with the Claude model he plans to ship, then judging whether the output meets the museum's needs.